**I don't set any cache markers. When Claude loops through web fetch and code execution inside one request, is the growing context cached anyway?**

Not without a marker. The Claude API adds its automatic breakpoint only when the request already contains at least one `cache_control` marker; a request without prompt caching gets none.

Once a marker is present, the behavior starts. Whenever Claude uses a server tool such as web search, web fetch or code execution, the API places a cache breakpoint on the server tool result before it runs the next iteration of the agentic loop. Later iterations of that same request then read the growing prefix from cache and don't reprocess it.